**My Managed Agents workflow run just ended. I assumed the session goes idle right then, but it didn't. Is something stuck?**

Probably nothing is stuck. In Claude Managed Agents (beta), a dynamic workflow run (a job with many pieces that the agent spreads over threads) produces an ending notice when it finishes, and the agent takes a turn on that notice. The session usually stays `running` through that turn.

The order is not guaranteed, so allow for exceptions. An idle with `requires_action` or `retries_exhausted` can come first. An interrupt or the session's budget can also hold the notice. If a run ends after you interrupted, the agent's turn on the notice might not come, so send a `user.message` or read the run's `result` yourself.